# Troubleshooting the Claude Files API in TypeScript

The Files API stores uploads that Messages API requests reference by `file_id`. The entries below apply to the `@anthropic-ai/sdk` package.

**A message that references a file used to work and now fails.** Check whether the file was uploaded with `expires_in_seconds`, the parameter that sets its expiry. Any Messages API request pointing at an expired file fails. Upload the file again and use the new ID.

**An existing file needs a longer expiry.** The expiry is fixed at upload and can't be changed later. A new upload can carry a different value, which must be a whole number between 3,600 and 7,776,000 seconds, or 1 hour to 90 days, measured from that upload.

**The `expires_at` field is missing for some files.** Look for the old `files-api-2025-04-14` beta header. Requests that send it receive `expires_at` only when an expiry was set. Through `client.files` with no beta header, a file without an expiry reports `expires_at` as `null`.

**Calls to `client.files` do not work on an older SDK.** Using `client.files` with no beta header requires SDK version 0.119.0 or later. The Files API has left beta, so upgrade the package and move older code off the header.

**The application runs on Amazon Bedrock or Google Vertex AI.** Neither platform offers the Files API, whatever the SDK version.

**A large upload does not go through.** Compare it with both limits: 500 MB for one file and 1 TB of total storage for the organization. Deleting files that are no longer needed is free.